**Worked examples: three flawed arguments and the patterns that expose them**

These cases come from `verifier_patterns.md`, the list of mental proof checks in the math-olympiad plugin of Anthropic's claude-plugins-official repository.

**Case 1: evidence from small cases.** The argument reads, "Checked m = 1, 2, 3: all blocks have rank 1." Pattern 17, "Test past the first nontrivial block", begins by asking why these cases are easy. For m ≤ 3 only 1×2 blocks occur, so rank 1 is forced. The degeneracy ends at m = 4, where a 2×2 block first appears, and the claim fails there. The general rule is that a pattern seen in small cases must survive at least one case past the point where the structure becomes nontrivial.

**Case 2: a reduction that goes in a circle.** A chain of reductions concludes, "Suffices to show ∫|P|² ≤ C·H." Pattern 18, "Tautological reduction", applies whenever a chain ends at "estimate X would finish it", and it substitutes the chain's own proven identities into X. Earlier, this chain established ∫|P|² = H + 2Re(OD') exactly. After substitution, the remaining estimate is the original conjecture plus a cosmetic shift. Recovering the starting conjecture, or anything at least as strong, shows that no reduction took place.

**Case 3: a theorem that proves too much.** A proof offers a bound "for all Dirichlet series with property P". Pattern 4, "Would it prove a famous open problem?", tries the statement on the zeta function ζ. The specialized bound would prove Lindelöf, a known open problem. The file's diagnosis of this kind of error is that the proof handled arithmetic input as though it were generic.